Through the Kajabi connector, Claude can carry out several kinds of work in a Kajabi creator business. It builds courses and coaching products, drafts email broadcasts and email sequences, and publishes blog posts and landing pages. The connector also lets Claude manage offers, search through contacts and products, and update the theme content of the user's Kajabi site.